# Weighing the options: drop the host or lift the block?

Two `400` codes in the Claude Tag API (beta, Claude Enterprise organizations only) reject a host named in a Bundle credential's `allowed_hosts` or `auth.token_endpoint`. Only one of them leaves a choice.

`credential_host_not_allowed` leaves none. The host is off limits to every credential, as Anthropic's own hosts can be, so it must come out of the request.

`credential_host_restricted` does offer a choice:

```text
{allowed_hosts or auth.token_endpoint}: a network rule of the organization blocks requests to a host, or holds them for approval
```

The "network rule" is a domain entry in one of the organization's Bundles.

**Option 1: drop the host.** This fits when the credential doesn't need it, and no domain entry changes.

**Option 2: change the entry.** This costs a search and carries wider consequences.

The search has to span the domain entries of every Bundle that the API lists, including Bundles attached somewhere else. A partial block on some methods or paths is enough to cause the error, and approval-requiring entries are shown as block entries. The API omits Bundles that Claude Tag manages, so an empty search moves to claude.ai and, failing that, to your Anthropic account team.

The consequences reach wherever the entry's Bundle applies, so edit it only if unblocking is safe in all of those places.

**An example.** A wildcard entry covers three hosts that your organization cares about, and your credential needs one of them. Replace the wildcard with the two hosts that must stay blocked. Had your host been the only one, nothing would be left to list, and you would delete the entry. Should the API refuse either edit, make it in claude.ai.